**Scheduled task triggers and trusted organizations**

Scheduled task triggers are among the calls blocked for other organizations' credentials in Anthropic-hosted Claude Code cloud sessions with **None** or **Limited** network access. Adding an organization to **Trusted organizations for sandboxes**, the list on the **Capabilities** page that allows keys from named organizations, doesn't unblock them. They stay blocked for listed organizations too, so send them from outside the session.